Editing a 300-page family memoir is Hana's winter project, and her first plan is to paste the whole manuscript into an AI model, add her instructions at the end, and keep chatting until the edit is done.

A better plan comes from Claude Academy's AI Capabilities and Limitations course, which teaches three strategies for using the context window as leverage. The context window is the fixed-size workspace that the model can attend to, and very long input pushes toward its limit. The strategies are front-loading important material, chunking long work, and re-supplying critical context. For Hana, front-loading means placing her editing rules at the top. Chunking means working chapter by chapter. Re-supplying means pasting the rules and the list of family names again when she starts a new conversation or when the current one has grown long.